**Remote Control changes in Claude Code 2.1.234**

Remote Control, through which phones and claude.ai/code connect to a Claude Code session, changed in version 2.1.234. Signing the computer in to a different claude.ai account or organization now stops the running session within seconds and says why; previously a misleading HTTP 404 appeared hours later. Effort picks made on a phone or on claude.ai/code also began applying to sessions hosted in the terminal, Claude Code Desktop or VS Code, and the session began publishing its effort level to connected clients.